Claude for Excel, Claude for PowerPoint and Claude for Word are Anthropic's add-ins that bring Claude into those three Microsoft apps. Anthropic announced that all three had become generally available. In the same announcement, titled "Collaborate with Claude across Excel, PowerPoint, Word and Outlook", a fourth add-in, Claude for Outlook, entered public beta for all paid plans. The release status therefore differed across the set: three add-ins were generally available and one was in beta.